CallMeMCP Phone, a Claude marketplace plugin for calling or texting a user's phone, is made by Serdar Oztetik. Its listing shows the developer tier "Verified". In the Claude marketplace, that tier marks plugins that come from developers whose identity Anthropic has verified.